"Think beyond time savings" is a tip from Claude Academy's workflow improvement planner for Claude.ai. Speed is only one thing to report when describing a process to Claude. Users should also note where quality suffers ("errors creep in during manual data entry"), where knowledge is trapped ("only Sarah knows how to do this"), where scaling fails ("works for 50 clients but breaks at 100"), and where stress peaks ("always a rush right before board meetings"). These observations lead to better solutions.